**Auto mode and block rules**

Auto mode in Claude Code began showing Claude the block rules from the user's settings in version 2.1.353, released December 18, 2026. The rules in question are those under `permissions.deny`, `autoMode.soft_deny` and `autoMode.hard_deny`. The change applied on every provider, and its purpose was to make Claude run into those rules less often.